**From `uprof_011CZkZCu8hGbp5mYRQgUmz9` to a Google Cloud label value**

Converted to lowercase, that user profile ID reads `uprof_011czkzcu8hgbp5myrqgumz9`, and lowercase is the form that a Google Cloud KMS key needs when a platform's customer creates it for Enterprise Frontier Safeguards (EFS) on Claude Platform. The customer applies the value alongside the organization label, at the step where the customer-managed encryption key (CMEK) guide adds that label. What returns to the platform afterward is the full resource name of the key. The label that holds the lowercase ID is named `anthropic-efs-user-profile`.